The Astravue App for Claude includes deletion tools, with names that begin with `astravue_delete_`. Among them are these five:

```
astravue_delete_attachment
astravue_delete_checklist_item
astravue_delete_custom_field
astravue_delete_custom_field_option
astravue_delete_filter
```

The end of each name identifies what it deletes: an attachment, a checklist item, a custom field, a custom field option, or a filter.